Three to five changes come first when a seller asks Claude what changed on their accounts or what to work on today. They are the ones most worth acting on, ordered by recency, signal strength, fit and deal stage, and smaller changes follow further down the report. That ordering is specified by the watchlist skill, one of the skills in the Common Room plugin.